Before each release, a ski-resort booking app runs a preflight script. The config file names one uploaded instruction package, `skill_abc123`, which the app's agent uses for lift-pass refund questions. The script currently fetches every package and loops through them looking for that one.

The loop is unnecessary. The package is a custom skill, and the Claude Platform Skills API has a Get Skill operation that retrieves a single skill by the ID in its path, `GET /v1/skills/{id}`. For this app the request is:

```http
GET /v1/skills/skill_abc123
```

The script was using List Skills, `GET /v1/skills`, which is the call without an ID. With the ID already in the config file, Get Skill addresses the right skill directly. The same path with the `DELETE` method is Delete Skill, so the preflight script must send `GET`.